To work out whether the browser use tool's retention and HIPAA terms reach a given call, check its endpoint and its tools. The terms are zero data retention (ZDR) eligibility, restricted for Covered Models, and no HIPAA eligibility, even though the API lets these requests through unblocked. They attach to a call that goes to `/v1/messages` and uses the `browser` toolset, the set of tools with which Claude navigates and reads webpages.